**Calling `GET /v1/compliance/apps/sessions/remote` with curl**

`GET /v1/compliance/apps/sessions/remote` is the Compliance API's List remote sessions endpoint, which returns metadata for Cowork sessions that run in Anthropic-managed cloud environments. This curl request calls it with an `anthropic-version` header of `2026-10-21` and passes the Compliance API key as a bearer token:

```bash
curl https://api.anthropic.com/v1/compliance/apps/sessions/remote \
    -H 'anthropic-version: 2026-10-21' \
    -H "Authorization: Bearer $ANTHROPIC_COMPLIANCE_API_KEY"
```

With no filters, the list spans every organization the key may read.